At 3 a.m. a serious finding lands in an online retailer's incident channel. A bot replies, more alerts scroll past, and someone leaves a passive emoji, but nobody has said they are handling it. The site reliability engineer reviewing the night asks whether that should count as someone picking it up.

Under the escalation timeout in `ONCALL.md`, the policy file of Anthropic's On-Call Kit, it does not. An acknowledgment is an explicit affirmative from a person: "ack", "on it", or a reaction the team has designated. Bot posts, alert traffic and passive emoji don't count. If a page-severity finding gets no human acknowledgment within the number of minutes the team set, it escalates to the next handle up the ladder. The template allows one escalation only, never a loop.